The skill-creator plugin's analyzer agent, when it analyzes benchmark results, receives three parameters in its prompt. `benchmark_data_path` is the path to the in-progress benchmark.json with all run results. `skill_path` is the path to the skill being benchmarked. `output_path` is where the notes are saved, as a JSON array of strings shaped like this:

```json
[
  "Without-skill runs consistently fail on table extraction expectations",
  "Skill adds 13s average execution time but improves pass rate by 50%"
]
```